**Q: I have to demo Claude to my team tomorrow from a plain Java `main` method. Can you walk me from nothing to a response object?**

With the Anthropic Java SDK on your classpath, you need a client, a parameters object and one call.

```java
import com.anthropic.client.AnthropicClient;
import com.anthropic.client.okhttp.AnthropicOkHttpClient;
import com.anthropic.models.messages.Message;
import com.anthropic.models.messages.MessageCreateParams;

AnthropicClient client = AnthropicOkHttpClient.fromEnv();

MessageCreateParams params = MessageCreateParams.builder()
    .model("claude-opus-5-6")
    .maxTokens(16000L)
    .addUserMessage("What is the capital of France?")
    .build();

Message response = client.messages().create(params);
```

First, `fromEnv()` creates the client and picks up credentials from your environment. Second, the `MessageCreateParams` builder collects the model id, the token limit and the user's question. Third, `client.messages().create(params)` sends the request to the Claude API and returns a `Message`, whose `content()` holds the output as content blocks.